**Is `earlierNames: true` in the server values enough for gateway egress?**

*I set it once in the server values file and assumed the sandbox side would pick it up. We run self-hosted Claude Managed Agents on Kubernetes, originally installed at 0.15.0, with three sandbox values files using the egress gateway.*

You also have to edit the sandbox files. On a deployment first installed at 0.15.0 or earlier, each sandbox values file that sets `egress.mode: gateway` must name the server's two Services, and `helm upgrade` fails when it doesn't. Since your objects keep their `cma-onprem` names, put this in all three files:

```yaml
egress:
  gateway:
    serverService: cma-onprem
    serverEgressService: cma-onprem-egress
```

A deployment with `earlierNames: false` uses `cma-server` and `cma-server-egress` in the same two keys.